**Building the `cma-filesync` image**

`cma-filesync` is the container image that copies files in and out of sandbox pods for self-hosted Claude Managed Agents on Kubernetes, where the Files API is in preview. Its Dockerfile is `kubernetes/filesync/Dockerfile`. Set `$REGISTRY`, `$TAG`, and `$PLATFORM` as you did when building the deployment's other images, change to the top directory of the archive for the release that you're running, and run this command, which builds and pushes the image:

```bash
docker buildx build --platform "$PLATFORM" -f kubernetes/filesync/Dockerfile -t "$REGISTRY/cma-filesync:$TAG" --push .
```